A freelance developer is adding video sessions to a tutoring website with the Zoom UI Toolkit and wants to know which settings the project cannot go without. The ui-toolkit skill of the partner-built Zoom plugin, kept in Anthropic's knowledge-work-plugins GitHub repository, marks two `.env` keys as required for the Zoom UI Toolkit (Video SDK). `ZOOM_VIDEO_SDK_KEY` is the Video SDK identity used when tokens are generated. `ZOOM_VIDEO_SDK_SECRET` is used on the server to generate tokens and signatures. The toolkit depends on Video SDK authentication, so the developer fills in both:

```
ZOOM_VIDEO_SDK_KEY=your_video_sdk_key
ZOOM_VIDEO_SDK_SECRET=your_video_sdk_secret
```

The third standard key, `ZOOM_UI_TOOLKIT_BASE_URL`, is optional. The secret belongs on the server and must stay off the client.